Pinned at the top of an architecture studio's Slack channels is a plea: "Please don't touch Claude's settings, our scripts manage them." People forget, and Claude ends up acting differently from one project channel to the next.

Claude Tag read-only mode replaces the plea with an enforced limit. It is an organization setting that stops most manual Claude Tag changes in claude.ai and Slack, which helps keep Claude behaving as the studio's pipeline set it. The pipeline here is the scripts that call the Claude Tag API, a beta limited to Claude Enterprise organizations. An organization owner enables it with **API / Terraform read-only mode** on the **Advanced** tab of Claude Tag's **Slack** page.

"Most" is not "all". The Claude Tag read-only mode rules list exceptions: people can, for example, still edit what a Claude Tag Bundle holds, and Bundles give Claude access to things such as repositories.